Farah's sailing-log assistant draws a separate card for each piece of Claude's answer. She currently guesses where a piece ends by looking for blank lines, and the cards split in odd places.

Those pieces are content blocks, and a Claude API stream announces each one's life in three steps. `content_block_start` fires when a text or `tool_use` block begins. A `content_block_delta` follows for every token or chunk of incremental content. `content_block_stop` fires when the block is complete. Her cards map directly onto that order in the Python SDK:

```python
with client.messages.stream(
    model="claude-opus-5-6",
    max_tokens=64000,
    messages=[{"role": "user", "content": "Summarize today's passage"}]
) as stream:
    for event in stream:
        if event.type == "content_block_start":
            print("\n[new card]", event.content_block.type)
        elif event.type == "content_block_delta":
            if event.delta.type == "text_delta":
                print(event.delta.text, end="", flush=True)
        elif event.type == "content_block_stop":
            print("\n[card done]")
```